**Welcome memo to a new engineer: why our travel planner relies on Claude's compaction**

You will soon notice that our customers plan trips in a single chat that can run for weeks. They come back, change a hotel, add a city and expect Claude to pick up the thread. A history like that creates two separate risks, and you should keep both in mind.

The first is capacity. A model's context window holds a limited number of tokens, and a chat that never ends can outgrow it. The second is quality: responses degrade as a conversation with Claude grows.

Compaction on Claude Platform addresses both risks. As the context window limit approaches, older context is summarized automatically, which extends how long a conversation or task can effectively run. Because a concise summary takes the place of the older content, the active context also stays small.

There are two supported ways to compact. With on-demand compaction, the developer decides when the summary is written. With threshold compaction, a beta feature, the developer sets a token threshold on Messages API requests and the API summarizes once input tokens reach it. We use the threshold kind because our chats have no natural moment at which we would want to ask for a summary.

Our product matches one of the two situations that threshold compaction suits best: a multi-turn chat that users should be able to stay in for a long period. The other situation is a task-oriented prompt that needs a lot of follow-up work, often tool use, and might exceed the context window. If you later build the itinerary-booking agent on our roadmap, with its many tool calls, you will be in that second case.